Several Node.js versions sit side by side on the workstation of a developer who maintains tooling for a research lab. He launches his agent script with one particular version and wants the agent's child process to run on that same one. So far he has been typing a full path into his code by hand.

The TypeScript Claude Agent SDK spawns a Claude Code CLI process as a subprocess, and the `executable` option of `query()` specifies which Node.js binary it uses for that. When the option is omitted, it defaults to `"node"`. To use the current runtime, the one already running his script, he passes `process.execPath`:

```typescript
import { query } from '@anthropic-ai/claude-agent-sdk';

const q = query({
  prompt: 'Your prompt here',
  options: {
    executable: process.execPath
  }
});
```

That value replaces his hand-typed path.